**About to create my first Compliance Access Key in claude.ai. Anything to settle before I click the button?**

Settle which organizations the key must cover, because a key's access is set at the moment it is created.

In claude.ai, a primary owner or organization owner creates the key, and a new key made there covers one organization. The exception to that one-organization default is a key created at admin.claude.com. If your Compliance API integration serves just one organization, claude.ai is the place to create it. If it has to span more, stop before creating a key in claude.ai that will cover only one of them, and look at admin.claude.com instead.